**Desktop extensions in Claude Desktop**

Desktop extensions are installable packages that run Model Context Protocol (MCP) servers locally, on the user's own machine. Through them, Claude Desktop gains secure access to three kinds of things: local resources, internal systems and personal tools. Because the MCP server inside the package runs on that machine, the setup avoids the complexity of remote infrastructure.